A developer reviewing a run wants to know which files the final report step touches and why the finished report has almost no bullet lists.

In the asset-comps synthesis phase, from the anthropics/life-sciences GitHub repository, Claude is told to read `waypoints/enumeration.json` and `waypoints/findings.json`, determine the organizational framework from the indication, and write `<workdir>/waypoints/competitive_map.md`.

A check follows. Claude searches the written file for lines that start with a list marker: `-`, `*` or a number and a dot, each followed by a space. Lines starting with `**`, such as "As of", aren't bullets. Every bullet outside "Other programs", Gaps and Sources is rewritten as sentences or a table row, and the search repeats until none are left. The instructions warn against skipping this step because "first drafts usually have some".